The Claude API supports skills, which are folders of instructions, scripts and resources that Claude loads dynamically for specialized tasks. Through the API, developers can use Anthropic's pre-built skills and can also upload custom skills. The README of the anthropics/skills repository points to the Skills API Quickstart on docs.claude.com for more detail.